**Q: Our code is on GitLab. The Claude Code Setup plugin would still recommend GitHub MCP for us, since it's all git anyway, wouldn't it?**

It wouldn't, going by the plugin's claude-automation-recommender skill, which recommends GitLab MCP for GitLab-hosted repositories. GitHub MCP is its pick for GitHub-hosted repositories that need issue or pull request (PR) integration, and the signal is a `.git` directory with a GitHub remote.

For GitHub projects, the skill suggests that Model Context Protocol server for issue-driven development, PR workflows such as review and merge operations, GitHub Actions pipeline access, and release management with tag and release automation. With GitHub MCP, Claude can create issues, review PRs, check workflow runs and manage releases.